Per-case cost rose 48% under "verify twice" and 39% under "be maximally thorough" when those instructions were measured in prompts for Claude apps on representative benchmark evals. No other cost-adding prompt pattern in the measurements came close: the pair together cost roughly twice as much as all the remaining patterns combined. Both belong to the class of action-triggering instructions, lines that lead Claude to perform extra work. The percentages indicate the likely shape of results and should be re-measured on each app's eval.